Deciding which Zoom events arrive over a WebSocket connection is a four-step setting in the Zoom Marketplace app. The Zoom plugin, a partner-built Claude plugin in Anthropic's knowledge-work-plugins repository, describes it in its WebSockets event reference: the method type is set to **WebSockets**, the wanted events are checked, and the subscription is saved, all on the page reached first through **Feature** → **Event Subscriptions**.